Schema caching of up to 24 hours since last use is not limited to requests that shape Claude's response with structured outputs. The grammar pipeline behind that Claude Platform feature has a second user, so the qualified zero data retention (ZDR) terms reach it too: nothing from prompts or Claude's outputs is stored, the JSON schema alone is cached, and Covered Models carry restrictions. That second user is strict tool use, which a developer enables with `strict: true` on a tool.